# Architecture decision record: defer the second Claude model in the bug-finding service

**Status.** Accepted.

**Context.** The service searches code for defects with a single Claude model. A proposal would add a second model to control cost. No measurement exists yet of how one model performs across effort levels. Effort is the Claude API parameter governing the amount of thinking, tool calling and self-verification; lowering it usually cuts cost per task, at an accuracy loss that varies with task and model.

**Decision.** We will first run two or three effort levels on a sample of production traffic, using a separate session per level. The resulting curve of score against cost is the baseline, and a multimodel design is adopted only if it beats that curve.

**Why we cannot assume `low` is acceptable.** On Anthropic's internal defect-search benchmark, Claude Opus 5.5 scored 34 points lower at `low` than at `medium`, for about a fifth of the cost. Claude Fable 5.2 gave up 4.3 points between `high` and `low`, for 37% less. The same `medium`-to-`low` drop on Claude Opus 5.5 cost other amounts elsewhere:

| Benchmark | Points lost | Time saved on a typical task |
| --- | --- | --- |
| DRACO | 13.3 | 84% |
| HLE | 3.4 | 30% |
| Internal physics problems | 14.0 | 47% |

**Precaution at the top of the range.** If Claude Sonnet 5.5 is included at `xhigh` or `max`, it may start review rounds of its own after the task is done, adding time and tokens. Those runs will carry, in the system prompt, the prompt from "Thoroughness at `xhigh` and `max` effort" in the Prompting Claude Sonnet 5.5 guide.

**Consequences.** The second-model proposal is reopened once the baseline is recorded.